Five people contributed to a sales proposal, and the result shows it: three typefaces and a blue that is not the company's blue. The marketing coordinator who has to approve the deck would rather not click through forty slides by hand.

Claude can handle this with the auxi plugin from the Claude marketplace. Working in the open PowerPoint presentation through the auxi add-in, Claude can check the deck against the organization's brand guidelines and then fix the fonts and colors that are off-brand. Both steps, finding the problems and correcting them, are part of what the plugin offers. To use it, the coordinator needs an active auxi license and Microsoft PowerPoint with the auxi add-in installed, running and signed in, with the proposal open.